**I typed "please run /code-review high 1234" in Claude Code and it wasn't treated as a command. Why not?**

Position is the problem. Claude Code recognizes a slash command only when it is at the very start of your message, so a command name in the middle of a sentence isn't picked up as a command. Put the command first and drop the lead-in words:

```
/code-review high 1234
```

Whatever text comes after the command name is passed to that command as its arguments. In this example, `/code-review` is the command and `high 1234` is its argument text, which asks for a review of pull request 1234.